**Continuing past the first page of polled events**

Polling means reading a session's events with GET requests, and in the Claude Managed Agents beta those results come in pages. A script that has handled one page and wants the next keeps the same URL and headers and adds a query string:

```bash
HEADERS=(
  -H "Content-Type: application/json"
  -H "x-api-key: $ANTHROPIC_API_KEY"
  -H "anthropic-version: 2026-10-21"
  -H "anthropic-beta: managed-agents-2026-04-01"
)

curl "https://api.anthropic.com/v1/sessions/$SESSION_ID/events?page=page_abc123" \
  "${HEADERS[@]}"
```

The parameter in that query string is named `page`, and `page_abc123` is an example value.